Looking up an event or a task, seeing whether a time is open, finding a free slot, and adding or changing a calendar item are all things a Mac user can ask Claude to do with one marketplace plugin. Each request is carried out through the BusyCal app on that Mac. The plugin that gives Claude these searching, availability and editing abilities is called BusyCal, and it is listed in the Claude marketplace.